**What do the extra browser members cost?**

*Thinking of turning on every optional member of Claude's browser toolset. How much bigger does my prompt get, and can I trim elsewhere?*

Switching on all four optional members of `browser_toolset_20260801` adds about 880 input tokens. That sits on top of the default overhead of about 6,600 tokens (about 6,670 on Claude Sonnet 5, about 6,610 on the other supported models). Trimming works too: the toolset entry's `configs` field is keyed by member name, each value accepts an `enabled` field, and members that you disable there lower the token count. One boundary applies: a `configs` that leaves no member enabled makes the Messages API return an `invalid_request_error`.